**Q: We compare results across runs, so I'd rather see an error than have Claude Code change models when Agent Platform rejects ours. Can I turn the switching off?**

Yes. Set `CLAUDE_CODE_DISABLE_MODEL_ACCESS_FALLBACK=1`, shown here for Bash or Zsh:

```bash
export CLAUDE_CODE_DISABLE_MODEL_ACCESS_FALLBACK=1
```

When Google Cloud's Agent Platform (formerly Vertex AI) rejects a session's model as unavailable in your project or region, Claude Code can move the session to another model. With this variable set, rejected requests fail instead of switching.

There is one catch. If you configured a fallback model chain, remove it as well, because Claude Code still moves to that configured fallback even with the variable set.